# Troubleshooting: "Your account is on hold" in Claude Code

**Symptom.** Claude Code prints one of these lines:

```text
Your account is on hold and can't use Claude Code. View details or appeal: https://claude.ai/restricted
Your account is on hold and can't sign in to Claude Code. View details or appeal: https://claude.ai/restricted
```

**Cause.** The Claude account behind the login has been suspended. The wording tells you when Claude Code found out. You get `can't use Claude Code` when it tried to renew a saved login and learned of the hold, and `can't sign in to Claude Code` when a sign-in you completed in the browser reported it.

**In scripts and agents.** Non-interactive mode (`-p`) and the Agent SDK report the same condition with the structured error code `account_on_hold`.

**What does not work.** Signing in again with the same account leaves the message in place. The hold is attached to the account, so a fresh login to that account changes nothing.

**What to do.**

1. Open https://claude.ai/restricted to read the details of the hold or to appeal it.
2. While the hold is being resolved, you can continue working if you have a credential that it does not affect. Either run `/login` with a different Claude account, or set an unaffected API key in `ANTHROPIC_API_KEY`.

**On older versions.** Before v2.1.235, Claude Code reported a held account as `Login expired · Please run /login`. The recovery steps for that message cannot clear a hold, so on those versions a suspended account looked like an ordinary expired login.